A container or a virtual machine around the whole shell session is the real control over commands that Claude requests through the Claude API bash tool. Inspecting command strings before running them catches obvious mistakes but enforces no boundary. When you add that inspection, enumerate what is permitted, because a list of banned commands lets through anything nobody foresaw. The permitted-commands approach is called an allowlist, and it is preferred to a blocklist.